**Do I have to restructure my count_tokens JSON each time I switch the cloud that hosts Claude?**

Not among Amazon Bedrock, Claude Platform on AWS, Google Cloud (Anthropic managed) and Microsoft Foundry. The example body for the beta count_tokens endpoint has one shape on all four: `messages`, `model`, a `system` array of text blocks, a `thinking` setting, and `tools` entries that each have a `name` and an `input_schema`.

```json
{
  "messages": [{"content": "Hello, world", "role": "user"}],
  "model": "claude-opus-5-5",
  "system": [{"text": "Today's date is 2024-06-01.", "type": "text"}],
  "thinking": {"type": "adaptive"},
  "tools": [
    {
      "input_schema": {
        "type": "object",
        "properties": {"location": {"type": "string"}},
        "required": ["location"]
      },
      "name": "name"
    }
  ]
}
```

One value does change: on Amazon Bedrock, `model` is written `anthropic.claude-opus-5-5`.